**Our third-party Claude Desktop deployment talks to a gateway whose certificate lists only IP addresses. It's signed by our company CA, yet turns started failing after an update. Why would a certificate from our own CA be rejected?**

Claude Desktop v5.11492.5 (2026-11-13) changed certificate checks for third-party deployments. The rule applies under a company certificate authority (CA) that limits which DNS names it permits. A certificate that carries IP addresses but no DNS name is refused when its common name is either an IP address or a domain that the CA does not allow. Turns sent to a gateway with such a certificate keep failing until the certificate lists an allowed DNS name, so the fix is to reissue it with a DNS name that your CA permits.